**Q: My connector is declared in `.mcp.json`, yet the legal-clinic setup gave it a ⚪ instead of a ✓. Why?**

A declaration alone doesn't earn a ✓. The cold-start-interview skill in Anthropic's claude-for-legal legal-clinic plugin tells Claude, when probing integrations, to report ✓ only if an MCP tool call actually succeeded. A connector that is configured but untested is to be marked ⚪, along with a one-line how-to for confirming it. The skill forbids reporting ✓ based on `.mcp.json` declarations alone, and gives its reason: doing so "misleads users into thinking something is wired up when it isn't."